A technical lead is told to pick a side by Friday: write the team's agent memory in-house or adopt a managed service. Michael Carpenter, who built the Feature Factory at Twilio with Claude Code, rejects the standard "build versus buy" framing. His approach is to build core pieces or an MVP, then integrate. He built local memory and dreaming himself because, he said, the patterns are really just API calls, and integrating anything deeply into a workflow means understanding the abstraction first. He also said the problem changed with scale. In his view, single-developer memory is a file-system problem, while multi-tenant agent memory with audit trails is an infrastructure problem, and the two have different right answers. The lead can use that distinction by first asking which of the two problems her team has.